**Q: I defined a `rootDir` install setting for my MCPB bundle. I assumed it would show up automatically as some `MCPB_CONFIG_` variable. Doesn't it?**

It doesn't. MCPB, the bundle format for local stdio MCP servers, has no auto-prefixed environment variables and no `MCPB_CONFIG_*` convention. Settings that the user fills in at install time, declared under `user_config`, reach the environment only when you wire them explicitly in `server.mcp_config.env`. Your server then reads exactly the names you declared there:

```json
"env": {
  "ROOT_DIR": "${user_config.rootDir}"
}
```

With that line in a v0.4 manifest, a Node server reads the value as `process.env.ROOT_DIR`. The variable name is your choice, and nothing is added in front of it.